**Q: I want to add a permanent line to our Claude API system prompt that discourages needless lookups. What's the math for deciding whether it pays?**

Net saving equals the cost removed by the behavior change minus the cost of the line's own tokens. A standing directive, meaning text that rides every request, is paid for on each call, so it has to come out positive against its own mass.

Price those tokens at the real cache-adjusted rate: what you actually pay given how much of the prompt is read from cache. The price of a cache read differs by model, so use the rate for the model you run. The subtraction can erase the gain. One measured 650-character directive changed behavior as predicted and only tied on cost. Confirm the net figure on your own eval.